Priya runs support operations for an online furniture shop, and her team built an order-tracking agent on Claude Managed Agents. A customer complained about one particular conversation, and Priya wants her developer to pull up what happened in that one thread of the session.

The fitting tool is List Session Thread Events, a beta endpoint of the Claude API for Managed Agents. It returns the events that belong to one thread within a session. The call is a GET request:

```
GET /v1/sessions/{session_id}/threads/{thread_id}/events
```

The developer fills in the session's ID and the thread's ID and gets back that thread's events, such as the customer's `user.message` and the agent's `agent.message` reply. The endpoint is in beta, and its example requests send the header `anthropic-beta: managed-agents-2026-04-01`.